**Porting the Claude Code Analytics API curl call into our HTTP client. Which pieces are headers and which belong in the URL?**

Two pieces are headers. `x-api-key` carries the Admin API key, read here from the environment variable `$ANTHROPIC_ADMIN_KEY`, and `anthropic-version` is set to `2026-10-21`. The parameters that shape the report go in the query string of `https://api.anthropic.com/v1/organizations/usage_report/claude_code`: `starting_at` for the day, `limit` for the page size, and `page` for the pagination cursor.

```bash
curl "https://api.anthropic.com/v1/organizations/usage_report/claude_code?\
starting_at=2025-09-08&\
limit=20" \
  -H "anthropic-version: 2026-10-21" \
  -H "x-api-key: $ANTHROPIC_ADMIN_KEY"
```

That request returns daily aggregated Claude Code usage for your organization on 2025-09-08, 20 records per page.